**Extending Python error handling for December 2026 Anthropic SDK releases**

Error-handling code built on the Anthropic Python SDK has several newer codes to recognize, depending on the installed version. For message creation, the 2026-12-21 release (2.24.0) brought `cmek_not_approved`. Three days earlier, 2.23.0 had contributed a trio: `schema_compilation_rate_limit_exceeded`, `organization_media_urls_disabled` and `organization_mcp_servers_disabled`. Going back to 2026-12-14, the code that came with 2.21.0 was `mcp_server_name_invalid`.